The Claude API's Enable API Key endpoint, which turns a disabled API key back on, can be called from curl as a POST with an empty body. The key's ID goes in the URL, and the request carries a `Content-Length: 0` header, an `anthropic-version` header and a bearer token in the `Authorization` header.

```bash
curl https://api.anthropic.com/v1/organizations/api_keys/$API_KEY_ID/enable \
    -X POST \
    -H 'Content-Length: 0' \
    -H 'anthropic-version: 2026-10-21' \
    -H "Authorization: Bearer $ANTHROPIC_API_KEY"
```